Create Listing for Etsy, a plugin in the Claude marketplace, includes seven skills. They are add-options-and-sizes, add-personalization, copy-a-listing, digital-listing, listing-from-photo, missing-facts-check and printify-listing. Each one covers a separate task connected with preparing listings or listing text for Etsy.